**Which tab a Claude browser call acts on**

When Claude issues a browser call without naming a tab, the application should run it in whichever tab is active. That default covers members of the browser use tool for which the `tab_id` parameter is optional, such as `hover`. The call's arguments arrive in `input`, which consists of precisely the parameters that member lists. Here `hover` carries only a viewport coordinate as its target:

```json
{
  "name": "hover",
  "toolset_name": "browser",
  "input": { "target": { "type": "coordinate", "x": 120, "y": 80 } }
}
```